**Q: When I attach S3 folders and files to a Claude Managed Agents session on Amazon Bedrock, is there somewhere to explain what each one is and what the agent should do with it?**

Yes. Both `s3_mount` (folder) and `s3_object` (file) resources in the beta Create Session request accept two optional text fields, and both are given to the model as context. `description` says what the folder or file holds, in up to 1024 characters. `instructions` says how the agent should use it, in up to 4096 characters.

```json
{
  "type": "s3_object",
  "mount_path": "/mnt/workspace/style.md",
  "region": "us-east-1",
  "s3_uri": "s3://example-bucket/docs/style.md",
  "description": "The team's writing style guide.",
  "instructions": "Follow it when drafting product copy."
}
```